Completed story points, the estimation units on issues, are what the `velocity` number records for each sprint in the Canopy project management specification. A sprint there is always in one of three states, future, active or completed, and it can exist without a goal, a start date or an end date because all three are optional. This definition appears in prompts/canopy/BUILD_PLAN.md, part of the GitHub repository anthropics/riv2025-long-horizon-coding-agent-demo, which Anthropic has archived.